Claude in Chrome, the browser extension through which Claude clicks and types on sites for you, can book rooms and add video links directly to calendar events. You can first review what needs fixing and then approve the changes. The approval can carry a preference, as in: "Yes, book those rooms and add the Meet link. Use a room on the 6th floor if available—that's where I sit."